An operations lead has a memory store with a current notes folder and an older archive folder whose name begins the same way. He wants only the current notes and worries that a filter will pull in both.

In the Anthropic Terraform provider, the `anthropic_beta_bedrock_memories` data source filters with `path_prefix`, which returns only memories whose path starts with the given prefix. Matching works on whole path segments, so `/notes/` matches `/notes/todo.md` but not `/notes-archive/todo.md`. The archive stays out of his results. The prefix must end with `/`, so he writes `/notes/` and not `/notes`.

```hcl
data "anthropic_beta_bedrock_memories" "current" {
  memory_store_id = "memstore_..."
  path_prefix     = "/notes/"
}
```

When he later wants everything, he omits `path_prefix`, and the data source lists the whole store.